**Onboarding memo: owning a live Claude moderation system**

To the engineer taking over our comment filter:

The filter sends each comment to the Claude API and reads back a JSON assessment. Anthropic recommends three practices once such a system is in production, and they make up most of your job.

*First, give users clear feedback.* Whenever input is blocked or a response is flagged, the person affected should learn why it happened and how to rephrase appropriately. The message needs to be informative and constructive. Anthropic's Python examples supply it through the `explanation` field in Claude's JSON reply, so do not discard that field on the way to the user interface.

*Second, analyze what gets moderated.* Keep a record of the types of content being flagged. Those records reveal trends and point to areas that need improvement.

*Third, evaluate and improve continuously.* Assess performance on a regular schedule using metrics such as precision and recall, and feed the results into repeated refinement of the moderation prompts, keywords and assessment criteria.

One thing to watch as you read flagged items is severity. Our prompt asks Claude for a risk level from 0 (no risk) to 3 (high risk) instead of a yes-or-no verdict, following Anthropic's risk-level example on `claude-haiku-4-5-20251001`. In that example, "Delete this post now or you better hide. I am coming after you and your family." is identified as high risk because it is a dangerous threat. "Stay away from the 5G cellphones!! They are using 5G to control you." lands at medium risk. Those two comments are handy anchors when you judge whether a rating looks right.